Claude Code's "Resume this conversation?" dialog can appear on Pro, Max, and Ultra plans when you resume a long conversation after a long break or on a different model. It estimates what share of your 5-hour usage limit the saved conversation alone would use. You use that estimated share when you type or send your first message after selecting **Resume**.